**Offboarding checklist item: copied secrets in Claude Enterprise**

Anyone holding a copy of an Admin API key's secret can keep using it, including a person who created the key and has since left your Claude Enterprise organization. Offboarding that person therefore includes three tasks in sequence: make replacement keys, move integrations onto them, and delete the originals. For the deletion, open https://admin.claude.com/api-keys, the API keys page of admin.claude.com. Alternatively, in claude.ai choose **API** under **Organization settings** (https://claude.ai/admin-settings/api-access) and use the **Keys** section.